A new hire has a freshly issued laptop and has been asked to try an automated error-fixing sample this week. He wants a list of what to install so that the setup doesn't stall halfway.

For the sentry-autofix quickstart in anthropics/claude-quickstarts, which fixes Sentry errors with Claude Managed Agents, the local tools are Claude Code for the guided setup, Node 22.9 or later, the `ant` CLI 1.34 or later, and `jq`. He also needs Anthropic authentication, in one of two forms: run `ant auth login` once, or take an API key from platform.claude.com and set it as `ANTHROPIC_API_KEY` in `.env`.

```bash
brew install anthropics/tap/ant
ant auth login            # or put ANTHROPIC_API_KEY in .env (cp .env.example .env)
```

A Sentry organization and a GitHub repository are required as well.